An extension author believes her work on the Model Context Protocol (MCP) should be part of the protocol itself. It is in Beta now, and she assumes she has to get it to Stable first.

SEP-3392 (created 2026-09-25) allows promotion into the core specification from either Beta or Stable. Both routes require a Standards Track SEP, which differs from the Extensions Track SEP used to enter Beta or Stable.

Once promoted, the extension's location in its `ext-<area>` repository becomes `specification/archived/<name>`. Control shifts as well. Protocol changes follow the rules of the core specification and are approved by the Core Maintainers, where an Extension Maintainer approved them before. Implementers can then expect the same stability as they do from the rest of the MCP core specification.